**Which files do I need from the release archive for my own sandbox image, and where do they go? Self-hosted Claude Managed Agents.**

Two scripts from `image-build/`, each installed under a new name and made executable. With the unpacked archive as the build context:

```dockerfile
COPY image-build/with-repositories.sh /usr/local/bin/cma-with-repositories
COPY image-build/with-egress.sh /usr/local/bin/cma-with-egress
RUN chmod +x /usr/local/bin/cma-with-repositories /usr/local/bin/cma-with-egress
```

`cma-with-repositories` clones one session's repositories. `cma-with-egress` points the session's tools at the egress gateway, if your server runs one. Both run before the worker, so put them in front of its command: `cma-with-egress cma-with-repositories ant beta:worker run ...`. An image that runs the archive's `kubernetes/sandbox/worker.sh` skips that last step only, since the script starts the worker that way.